An unknown hook `type` and a hook declared outside the `hooks` key are two problems Claude Code reports when a managed settings source holds a hook it can't load. During a `-p` run, each one gets a stderr line shaped `<source> (<field>): <message>`, with the field included when one exists. Versions earlier than v2.1.300 placed this case below `Managed settings failed to load; policies from the failed source are NOT in effect:`. Since v2.1.300, the header begins `Managed settings contain invalid entries, including PreToolUse/PermissionRequest hooks that are NOT loaded`.